**First week with the Claude API! My search index gives me rows with a link, a headline and a body. How do I shape one into something Claude can cite?**

Turn each row into a `search_result` content block. Four fields are required:

- `type`: must be the string `"search_result"`
- `source`: a string saying where the content came from, so your link
- `title`: a descriptive string, so your headline
- `content`: an array of text blocks holding the actual content, so your body

```json
{
  "type": "search_result",
  "source": "https://example.com/article",
  "title": "Article Title",
  "content": [{"type": "text", "text": "..."}],
  "citations": {"enabled": true}
}
```

Note that `content` is an array, not a plain string. The `citations` object is optional, but include it as shown, since citations are off by default.